**How ANTHROPIC_API_KEY affects Claude Code billing**

The `ANTHROPIC_API_KEY` environment variable determines who pays for Claude Code usage whenever it contains a key. Charges go to the API account associated with that key, at API pay-as-you-go rates. Being logged in does not change this: the key's account is billed even when the user has signed in to Claude Code with a claude.ai subscription or with a different Console account.